**`ANTHROPIC_AWS_API_KEY` and its permission requirement**

`ANTHROPIC_AWS_API_KEY` holds a workspace API key for Claude Code on Claude Platform on AWS, the Anthropic-operated Claude API with AWS authentication. When it is set, the key takes precedence over SigV4 signing with AWS credentials. The principal that uses the key also needs the `aws-external-anthropic:CallWithBearerToken` action. A stale key is regenerated in the AWS Console under **Claude Platform on AWS → API keys**. To make Claude Code fall back to your AWS credentials, unset the variable:

```bash
unset ANTHROPIC_AWS_API_KEY
```